**Trying Claude from an existing OpenAI SDK codebase**

A team that already has working OpenAI SDK code may want to see how Claude models perform on the same tasks before rewriting anything. Anthropic serves that need with a feature that accepts calls from official OpenAI SDKs once a handful of lines are edited: the OpenAI SDK compatibility layer of the Claude API. Side-by-side comparison and capability testing are what it was chiefly built for. In most use cases it is not regarded as ready for production or as something to depend on over the long term.